**What altering thinking blocks does in a Claude tool loop**

Thinking blocks (`thinking` and `redacted_thinking`) carry the model's reasoning, and the Claude API reacts to how they are sent back with a tool result:

- Editing, reordering, or dropping some blocks of a run returns a 400 error.
- Keeping `thinking` and dropping `redacted_thinking` makes the turn incomplete and can return a 400 error.
- Dropping all the thinking blocks costs the model that reasoning, even when no error appears.

With the assistant message unchanged, a supported model such as Claude Opus 5.5 continues from its reasoning.